How long should a script wait before waking someone about an event that has not turned up? A car rental firm's developer picked 48 hours by guesswork and now chases events that were merely late.

In the Compliance API's daily Security posture check, two decision-table rows cover this gap. Row 10 applies when the endpoint shows an `attestation` but the store holds no activity for the control, or only ones older than `attested_at`. Row 11 applies when `status` is `failed`, `current_value` is `null`, and the store lacks an attestation as `control_failed`. For both, read the Activity Feed again. Store and flag a placeholder, a stand-in record, only if nothing arrives within 15 days, which is the reach of the daily re-read of the feed. The first run for an organization is the exception: store the placeholder at once, with no review.